Live previews are the Claude Managed Agents feature for rendering an assistant's text piece by piece while the model is still generating it. They change the default timing of the session event stream. Without them, text shows up only inside buffered `agent.message` events, and each of those is emitted after the model request that produced it has finished. A client that enables previews on its stream connection sees fragments during that wait, and it still receives the buffered `agent.message` when the request finishes normally.